Before a webinar, a marketing specialist wants to find the invitee group by name, see who is in it and add a few late names. HubSpot Lists (v3) group contacts, companies and other records for marketing segmentation, and the API reference of the HubSpot plugin in Anthropic's claude-tag-plugins repository gives the calls.

Search finds lists by name, and the memberships call returns the record IDs in a list:

```
POST /crm/v3/lists/search
{query, offset, count}

GET /crm/v3/lists/{listId}/memberships
```

Adding and removing members both take an array of record IDs:

```
PUT /crm/v3/lists/{listId}/memberships/add
PUT /crm/v3/lists/{listId}/memberships/remove
[recordId, ...]
```

These two calls work only on MANUAL and SNAPSHOT lists, not on DYNAMIC ones. If the invitee list is DYNAMIC, the late names cannot be added this way.